**Q: The Ontora connector for Claude is read-only, right? I assumed it just pulls up results from interviews someone already ran.**

That's mistaken. Besides answering questions, the Ontora connector lets you organize employee interviews through Claude. You can define what you want to learn, create and edit interview campaigns (groups of interviews around a shared topic), add participants and track progress. You can also start, pause or resume a campaign. Starting one has an effect on other people: Ontora's marketplace listing warns that "Starting a campaign can send invitations to participants." A campaign started through Claude may therefore reach the employees you added to it.